On his laptop, Ravi has a command that fires each time Claude Code starts, saved in the settings file under his home directory. In cloud sessions it never fires, and he can't find where the cloud equivalent is configured.

His command is a SessionStart hook in the user-level `~/.claude/settings.json`, and hooks there stay on his machine. For project setup that should also happen in the cloud, the hook belongs in a settings file such as the repository's `.claude/settings.json`. In an Anthropic-hosted environment, repository hooks aren't loaded in a session with several repositories, and a project's cloud threads don't run them either.

Setup scripts, the Bash scripts that run before Claude Code launches in cloud sessions, are configured somewhere else. Ravi enters one in the environment dialog at claude.ai/code, and shared environments also use the **Cloud environments** admin page.